**Attaching a code to an extracted value**

To get a `code`, a `code_status` and a `display` attached to a value taken from a clinical note, step 3 of Anthropic's clinical-note-extract skill (anthropics/healthcare) looks the `value` up against a connector that the user has. The schema author identifies that connector through the `via` parameter, using the identifier the connector responds to, which is `icd10cm` in the skill's own example. The validation kind that requests this lookup is `terminology`, written under the field's `check` key:

```json
"check": {"kind": "terminology", "via": "icd10cm"}
```